Reviewing a pull request for an inventory widget, a tech lead notices that the author wrote a small message handler between the iframe and its host. It passes every test and logs no errors. She wonders what it might be missing.

In an MCP App, a minimal hand-written `postMessage` bridge silently drops requests the host sends to the widget. Two examples are `ping`, a liveness check, and `ui/resource-teardown`, the host's request that the widget clean up before unmount.

The practical effect depends on the host. claude.ai on the web sends neither request, and Claude iOS sends `ui/resource-teardown` only when the user navigates away from the conversation, so nothing is lost on those two. For production she asks the author to adopt the `App` class from `@modelcontextprotocol/ext-apps`, which handles the full host request surface.